# How to turn on the Claude Enterprise migration for Claude Desktop on Linux

On Linux, Claude Desktop reads its managed configuration from the root-owned file `/etc/claude-desktop/managed-settings.json`. Moving users' work from a cloud provider setup, called Claude (third-party), to Claude Enterprise requires a key in that file.

1. Copy the **Organization ID** from **Organization settings > Organization and access**.
2. Add `importThirdPartyHistoryIntoOrgUUID` at the top level of the JSON object that is already in the file, beside your other keys. Write the ID as a JSON string, in quotation marks. The second key shown, `forceLoginOrgUUID`, is optional and blocks Claude accounts outside that organization.

```json
{
  "importThirdPartyHistoryIntoOrgUUID": "YOUR-ORGANIZATION-UUID",
  "forceLoginOrgUUID": "YOUR-ORGANIZATION-UUID"
}
```

3. Confirm that Claude accepted the file. Its ownership, its permissions or invalid JSON can make Claude reject it, and Claude then reads none of the keys in it, so nothing migrates. Search `main.log` in `~/.config/Claude/logs/` for `managed-settings.json` to see whether that happened.
4. Deploy to a few Linux computers before the rest, and run the same small first round on each other operating system in the fleet. When the configuration also sets `allowedWorkspaceFolders`, the list that limits which folders the migration brings, open a migrated project and a session inside it on those first computers and check that the files are present before going further.
5. Leave `importThirdPartyHistoryIntoOrgUUID` in the file after the move, and don't delete the Claude (third-party) data. **Settings > Privacy > Import** depends on both.

Tell users that the copy runs in one direction. What they do in Claude Enterprise remains in Claude Enterprise and won't show up in Claude (third-party).